# Worked example: pinning an npm MCP server with a lockfile for the Claude plugin directory

An organization with Verified status, which lets its directory plugins run npm packages, wants a plugin to start an MCP server published on npm and pin it with a lockfile. This form covers MCP servers and doesn't cover LSP servers.

**The server entry.** In `.mcp.json`, `command` is `npx`, and `args` open with `-y` and the exact version. No other `npx` option appears, and no shell such as `cmd /c` wraps it.

```json
{
  "mcpServers": {
    "my-server": {
      "command": "npx",
      "args": ["-y", "<package>@1.2.3"]
    }
  }
}
```

The package named there is the server's own, not a script runner like `tsx` or `zx`.

**The `package.json`.** The same version goes under `dependencies` and in no other list. The file has no `overrides` and no `resolutions`. Giving the plugin's own `package.json` the package's name would not count as listing it.

```json
{
  "dependencies": {
    "<package>": "1.2.3"
  }
}
```

**The `package-lock.json`.** The team commits it in the root of the plugin folder and confirms that:

- every package, development packages included, comes from the public npm registry with one sha512 hash
- the file is under 2 MiB and free of Git conflict marks
- it is the only lockfile, in version 2 or 3, and matches `package.json`
- no `workspaces`, `bundleDependencies`, `node_modules` or settings file such as `.npmrc` accompanies it

**Skills and commands.** Their `allowed-tools` are cut to Read, Grep, Glob and LS. Validation in the developer portal blocks any other tool with **Pre-approved tools are limited beside a dependency install**.